# Questions admins ask about SSH in Claude on Team and Enterprise plans

**Do we have to set up Claude Science before members can use SSH?**
No. Except in HIPAA organizations, SSH is enabled by default even before set-up. Where **Chat and Cowork unified** or Cowork in the cloud is in use, adding an SSH connection in the **Code** tab of the Claude desktop app is enough for a member to let Claude work on that machine in chats and tasks.

**Which settings does SSH depend on?**
Claude Code's **Desktop** setting has to be left on. Running Claude Science code over SSH additionally needs **Members' computers**, whereas shell commands, which run with no sandbox, don't need it.

**What does Computer access do here?**
Found in **Organization settings > Capabilities**, it lets members use **Add compute** for chats and reach their SSH machines from the web or a phone.

**So does turning Computer access off block SSH?**
That isn't enough to block SSH in the desktop app, whether you do it for one role or the whole organization.

**What does block it?**
For chats and Cowork tasks, switch off **SSH in chats** in **Organization settings > Capabilities**, if your organization has it. After Claude Science is set up, you can reach the same control in **Organization settings > Claude Science** under the name **SSH**. Blocking needs desktop app version 18.57950.2 or later.

**Does that cover Claude Code's desktop sessions?**
To block those as well, turn SSH sessions off in managed settings.

**Can we allow some servers and not others?**
Yes. You can restrict which hosts members are able to connect to.